Generating a million tokens for $25 instead of $50, and sending a million for $5 instead of $10, is what happens when Claude Fable 5.1 requests go through the Batch API, which cuts input and output prices in half. Prompt caching on Claude Fable 5.1 has its own charges per million tokens. Reading from the cache is the cheapest item at $0.25, a 5-minute write costs $12.50, and a 1-hour write costs $20, double the model's standard $10 input rate.